The state diagram for a field-service reporting app has an arrow from "waiting" to "cleared" and none pointing back. It models elevator-repair firms that applied to Anthropic for zero data retention (ZDR) on Covered Models and were then moved to the app's ZDR workspace on the Claude API.

The diagram needs a return arrow, because Anthropic can withdraw an end customer's approval. The signal is the `data_retention_exemption` status on the firm's user profile, found at `programs.efs.features.data_retention_exemption.status` when the profile is retrieved by ID. Once it stops being `active`, the app moves that firm's requests back to the workspace with 30-day retention.

Nothing in ordinary traffic triggers this transition, since requests through the wrong workspace return no error. The app checks each firm's status on a schedule and reroutes from the result.